**Q: Is `AnthropicFullAccess` mandatory for whoever sets up Enterprise Frontier Safeguards on Claude Platform on AWS? I was told custom policies aren't supported.**

Either route works for Enterprise Frontier Safeguards (beta). The IAM principal you sign in with needs permission to set up storage; `AnthropicFullAccess` includes it, and a policy you write can grant it too. In your own policy, allow these ten `aws-external-anthropic` actions on `Resource: "*"`:

- Storage: `RegisterAccountExternalStorage`, `ActivateAccountExternalStorage`, `GetAccountExternalStorage`, `ListAccountExternalStorages`, `UpdateAccountExternalStorage`, `DeregisterAccountExternalStorage`
- Programs: `GetAccountPrograms`
- Workspace policy: `GetAccountWorkspacePolicy`, `UpdateAccountWorkspacePolicy`
- Compliance: `UpdateComplianceSettings`

Include all ten even if the "IAM actions for Claude Platform on AWS" page omits them. A custom policy also needs the console, workspace and key actions listed on that page, plus `sts:GetWebIdentityToken` and `sts:TagGetWebIdentityToken`.